# Four questions about delegating to subagents with Claude Fable 5.1

In a coding agent, the *lead agent* is the model that owns the task, and *subagents* are helpers it hands pieces of work to. The *harness* is the developer's code that executes tools and assembles the conversation. These answers apply when Claude Fable 5.1 is the lead.

**Should the lead pause every time it delegates?**
No. A harness that halts the lead until each subagent finishes leaves the lead idle during that whole stretch. Build the harness so that Claude Fable 5.1 is free to move on after handing work off.

**What does that freedom buy, and what does it cost?**
On coding tasks, the average time to completion goes down. Quality, token usage and cost stay at similar levels, so the gain is in elapsed time rather than in a smaller bill or a better result.

**What if the lead cannot proceed without a subagent's answer?**
Offer it a dedicated tool whose only job is to wait for a result. This tool is distinct from the one that launches subagents, which hands control back right away. With both tools available, waiting becomes a call that the model chooses to make instead of something the harness imposes.

**Will Claude Fable 5.1 always use the free time?**
It will not. Even in a harness that permits it to continue, Claude Fable 5.1 frequently waits for its subagents anyway. The lower average comes from the subset of runs in which the lead picks up other work in the meantime, so a single run in which it waits does not show that the setup is broken.